A head of maths has drafted next year's plan and worries that one unit arrives before pupils have met the ideas it depends on. He wants a second opinion on the order before sharing it with his department.

The `audit-sequence` item in the Oak National Academy plugin for Claude is built for this check. It compares a draft plan with two things from Oak. One is Oak's thread-graph of coherently sequenced units. The other is the set of prior knowledge statements that each of those units records. His concern is about order and prerequisites, and those are the two references the check uses.

The plugin describes `audit-sequence` as meant for requests to audit, sanity-check or sequence-check a plan. With the plugin added to Claude, he can share his draft and ask Claude to sequence-check it.